Kofi has just saved a link to his agency's permitting system and added a package of commands for the inspectors. Out of habit he starts drafting a ticket that asks the endpoint team to roll the changes out to every laptop.

The ticket isn't needed. In Claude for Government, administrators do not push a new connector or plugin to devices. A connector lets Claude reach another service, and a plugin packages skills and commands for Claude Desktop. Once either is saved in the web portal, Claude Desktop picks it up when it next checks for changes.

Claude Desktop makes that check at launch and while it runs, and it asks members to restart when a change needs it. Kofi's work ends at saving the connector, with Claude Desktop chosen under Apply to, and adding the plugin.